"Help me with my kitchen" is all that Aiko, a first-time homeowner, has written to Claude, and she suspects the request is too vague to produce anything she can shop from.

The example kitchen renovation prompt in Claude Academy shows how specific to be. After asking Claude to identify the style in uploaded images, it names five categories: countertops, cabinets, flooring, backsplash, and hardware. It asks for 3-5 options per category at budget, mid-range, and premium levels, with brands, pricing, quality ratings, and investment priorities. It then requests a workbook with four parts: a style guide whose color palette includes hex codes, a material database, three packages with auto-calculating formulas, and an ROI (return on investment) sheet. Aiko can upload her own saved pictures and use that structure for her request.